The Slack plugin is listed in the claude.com plugin marketplace, where it is described as a set of Slack AI tools for users and developers. It covers two kinds of work. People can interact with their Slack workspace by way of the Slack MCP server, and they can use the plugin's skills to develop Slack apps.